**The Common Room contact-research skill: an introduction**

Among the partner-built plugins in Anthropic's knowledge-work-plugins GitHub repository is one for Common Room, which connects Claude to Common Room's MCP server. One of its skills, contact-research, researches a specific person using Common Room data, and its reach extends to people who are not yet in the user's workspace. It triggers on "who is [name]", "look up [email]", "research [contact]", "is [name] a warm lead", "what does [email] do", or any other contact-level question.

The skill limits what Claude loads. One example is *company context*, defined as what the user's company sells and who it sells to (its ICP). Claude is told to load this only when a step uses it, meaning fit, ICP or positioning, and to leave it out of plain lookups. The first place to look is `Me.company`, which gives the company's name, domains and a summary. When that is empty, Claude looks the company up as an Organization, then searches the web. If neither helps, it asks the user once per session.

Contact details are fetched just as selectively. Claude calls `commonroom_get_catalog` to learn which Contact properties the workspace has, then calls `commonroom_list_objects` with only the `properties` the question needs. Values from `leadScores` are reported as the raw score or percentile, never as a label.

For a contact in the workspace, the research ends with two steps. The first is a short snapshot of the contact's company: open opportunities, expansion or churn signals, whether other contacts there are active, and how this person's engagement compares to theirs. The second is a choice of the 2–3 strongest conversation hooks, drawn from the contact's own recent activity, a visited page that signals evaluation, a job change or company news, the persona assigned by Common Room's Spark research, or a role in an active deal.